**Q: I've configured several managed MCP servers for Claude Desktop and left Authorization server blank without trouble. When is it actually mandatory?**

With **OAuth** set to **Bring your own client**, **Authorization server** is required whenever the entry uses **Client secret**, **Client secret helper script**, or **Auto-connect with your identity provider**. When a secret is involved, Claude Desktop sends it only to the token endpoint of the issuer you name there.

The field is also required, as a single entry, when you turn on **Omit resource parameter** or **Auto-connect**, unless you set **Tenant ID**, or set both **Authorization URL** and **Token URL**.

In every other case you can leave it blank. Filling it in anyway pins sign-in to a known issuer.